The launch command that works on Svetlana's Mac fails on her colleague's Windows laptop, where the chatbot cannot seem to find the tool server at all.

They are running the Kotlin tutorial client for the Model Context Protocol (MCP), which takes the server's location as an argument. The checklist for server path issues starts with confirming that the path is correct and switching to an absolute path if the relative one isn't working. The matching runtime must be installed: java for Java, npm for Node.js, or uv for Python. The file extension must also be right: `.jar` for Java, `.js` for Node.js, `.py` for Python. On Windows, the path needs forward slashes or escaped backslashes, and either format works:

```bash
java -jar build/libs/kotlin-mcp-client-0.1.0-all.jar C:/projects/mcp-server/build/libs/server.jar
java -jar build/libs/kotlin-mcp-client-0.1.0-all.jar C:\\projects\\mcp-server\\build\\libs\\server.jar
```